**Decision guide: which personalization option helps a new Claude model adapt to you?**

When a Claude model is deprecated and you move to a newer one, several personalization options can help the new model fit your preferences. Using them amounts to giving the model feedback. The right choice depends on what you want it to pick up.

| Your situation | What to try |
|---|---|
| You want the new model to learn how you communicate and what you prefer | Enable memory and allow Claude to search past chats, which can help it adapt immediately |
| You have specific directions you want Claude to follow | Put them in a project as custom instructions |
| Claude needs background to understand your needs | Add it to a project as custom context |
| The model talks more or less than you like, or its tone differs | Shape the behavior at whichever scope fits |

**Choosing a scope.** Behavior can be shaped in three places:

- *One conversation*, when the preference concerns only the exchange at hand.
- *One project*, when it concerns a particular line of work.
- *Your entire account*, when you want it to apply across your use of Claude.

**One option or several?** Not every strategy for a model transition is applicable in every circumstance. Someone with little chat history, for example, has less for past-chat search to draw on and may lean on a project's custom instructions. Anthropic expects that in most cases some combination of strategies can help smooth the transition, and it encourages users to experiment with these and with others of their own to find what works best.